`.into()` closes every `ImageBlockParam` and `DocumentBlockParam` entry in the array passed to `MessageParam::user([...])` in the Anthropic Rust SDK (beta). A `ContentBlockParam::text(...)` entry needs no such call. One Claude API user message can therefore hold several images, a document and a question:

```rust
let chart = tokio::fs::read("chart.png").await?;
let question = MessageParam::user([
    ImageBlockParam::from_bytes(chart, Base64ImageSourceMediaType::Png).into(),
    ImageBlockParam::from_url("https://example.com/photo.jpg").into(),
    ImageBlockParam::from_base64("iVBORw0KGgo=", Base64ImageSourceMediaType::Png).into(),
    DocumentBlockParam::from_file_id("file_abc123").into(),
    ContentBlockParam::text("How do these compare?"),
]);
```